**Schema notes: a SQL table for Compliance API remote session metadata**

This table stores the objects in the `data` array that `GET /v1/compliance/apps/sessions/remote` returns to a Claude Enterprise organization. The `next_page` token beside that array belongs to the paging loop and gets no column.

```sql
CREATE TABLE remote_session (
  id                 TEXT PRIMARY KEY,  -- cse_01WpQrStUvXyZaBcDeFgHjK6
  organization_uuid  TEXT,
  user_id            TEXT,              -- from user.id
  user_email_address TEXT,              -- from user.email_address
  agent_id           TEXT,
  started_by_user    TEXT,              -- raw JSON
  status             TEXT,
  created_at         TEXT,
  updated_at         TEXT,
  product_surface    TEXT,
  claude_project_id  TEXT,
  scheduled_task_id  TEXT,
  tags               TEXT               -- raw JSON
);
```

**Both owner columns allow nulls.** Ownership goes to a user or to an agent, never to both, so a row fills `user_id` or `agent_id`. On a user-owned row, `agent_id` and `started_by_user` are null.

**Join on `user_id` instead of the email address.** The `email_address` value is `null` once the owner is no longer a member of an organization that the key can read.

**`status` and `product_surface` are free text.** An enum or a `CHECK` list would reject values that ship later. Store unrecognized values as they arrive, and have the loader ignore fields that it does not expect, so that new statuses and product surfaces do not stop the import.

**`claude_project_id` has no prefix constraint.** A claude.ai project ID starts with `claude_proj_`, while an ID in the new projects experience starts with `chan_`. A null is ambiguous: the session may be outside any project, or it may have outlived a deleted project in the new projects experience. A report should therefore label null rows "no project ID" instead of "never in a project".